`client.beta.agents.create()` is the first call in every Claude Managed Agents flow. It produces an agent: a persisted, reusable, versioned object that holds the model, system prompt and tools. Once that agent exists, `client.beta.sessions.create()` starts a session, which is a running instance of the agent inside an environment, and points to the agent by its ID. The order is fixed, since a session has no meaning without an agent to reference. Both methods appear here under their TypeScript SDK names, in the `beta` namespace.